# Code review: a "branch this chat" helper built on the TypeScript Agent SDK

The submitted helper forks a session, names the fork and continues it:

```typescript
import { forkSession, renameSession, query } from "@anthropic-ai/claude-agent-sdk";

async function branch(originalId: string, userTitle: string, prompt: string) {
  const fork = await forkSession(originalId);
  await renameSession(fork.sessionId, userTitle);
  return query({ prompt, options: { resume: originalId } });
}
```

**Blocking: the wrong session is resumed.** `forkSession()` returns `{ sessionId }`, the UUID of the new session. That value has to go into `resume` to continue the fork. As written, the prompt lands in the original conversation.

**Blocking: `userTitle` isn't validated.** `renameSession()` appends a custom-title entry and needs a title that is non-empty after trimming whitespace. A user who submits only spaces breaks that rule.

**Should fix: failures aren't handled.** `forkSession()` throws if `sessionId` isn't a UUID, if the session can't be found, or if the session has no messages. Should this helper later accept `upToMessageId`, an ID that matches no message in the transcript also throws.

**Note for the interface.** A fork doesn't carry over the original's file checkpoints. Don't offer to rewind the branch to a checkpoint captured before the fork, since that isn't possible.

Suggested revision:

```typescript
async function branch(originalId: string, userTitle: string, prompt: string) {
  let forkId: string;
  try {
    ({ sessionId: forkId } = await forkSession(originalId));
  } catch (error) {
    throw new Error(`Could not fork ${originalId}: ${error}`);
  }

  if (userTitle.trim() !== "") {
    await renameSession(forkId, userTitle);
  }
  return query({ prompt, options: { resume: forkId } });
}
```